# Troubleshooting: preserved-thinking 400s that appear without a code change

**Symptom.** A Claude harness that has edited conversation history for some time without errors starts receiving 400 responses. The requests replay earlier `thinking` blocks and do not set `prefix_mismatch_behavior`, the field that controls what happens when the prefix check finds that content before a block has changed.

**Why it worked before.** With the field unset, an edited-history request might or might not receive the 400. That uncertainty applies to models other than Claude Opus 5.6, Claude Sonnet 5.6, Claude Fable 5.2, Claude Mythos 5.2 and Claude Mythos 5.1. A past success says nothing about the next request.

**Things to check**
- *Did the workload move?* Requests sent from a new organization or a new cloud account are not covered by results seen on the old one.
- *Is it on Bedrock or Vertex?* There the 400 applies to accounts and projects whose first use of Claude on that platform was on or after August 31, 2026. For accounts and projects that started earlier, the 400 may or may not occur.
- *Does the failure repeat on every turn of the same conversation?* Look at the recovery code. If it strips thinking after a 400 but keeps no record, the refused blocks return in the next request and fail again for the remainder of the conversation.

**Resolution.** Remove the history edits from the harness, or give `prefix_mismatch_behavior` an explicit value. Where thinking is stripped after an error, make the strip deterministic and record it.